**Labeling a PDF as APPROVED, DRAFT or CONFIDENTIAL**

Marking a PDF as APPROVED, DRAFT or CONFIDENTIAL, or with custom wording of the user's choice, is done with a stamp placed on the document. Getting the stamped file back out is a download from the viewer toolbar, which exports the annotated PDF. Both the stamping and the export are features of the PDF Viewer plugin, which Anthropic hosts in the anthropics/knowledge-work-plugins repository.